**`iam_user_actor` in a Bedrock agent's `created_by`**

`iam_user_actor` is the `type` that describes an IAM user in `created_by`, the field that identifies an agent's creator in the Claude Managed Agents beta on Amazon Bedrock. Its `arn` is the IAM user's ARN at the time of the request. Its `iam_user_id` is the user's unique ID. Renaming the user changes the ARN and leaves the ID as it was.